At 7am the delayed production file finally arrives, and a day-shift supervisor hesitates to run the report again in case the meeting ends up with two versions.

Running it again is safe. In Anthropic's Claude for Manufacturing plugin, re-running morning-plant-pulse for a day already reported overwrites that day's record, keyed `<site>_<YYYY-MM-DD>`, and updates the same dashboard. It never creates a second record or a second page. A late export is handled exactly this way: the re-run replaces the `data_complete: false` record, which marked the day as incomplete, with the complete one.

One case does produce a new page. If someone renamed the Operations Command Center dashboard, the title lookup cannot find it, so a new one is created and the run says so.